On Monday morning, several analysts tell a marketplace operator that they can no longer install the reporting plugin from the company's Claude Code marketplace. His only change on Friday was extending the list of commands that should trigger a suggestion for it, from nine names to twelve.

That edit is the cause. In `marketplace.json`, each recognized field of a plugin's `relevance` block has a limit, and the `cli` signal allows 10 entries of 64 characters each. A recognized field whose value exceeds its limit invalidates the whole plugin entry, so users can't install that plugin from the marketplace until the value is fixed.

He needs to trim the list to 10 names or fewer. The command `claude plugin validate` reports the same limits, so validating the marketplace before publishing would have exposed the problem. Unknown fields under `relevance` behave differently: Claude Code ignores them at load time.